The privilege-log-review skill in the litigation-legal plugin of Anthropic's claude-for-legal repository uses ✅ for entries that it treats as confidently privileged, such as a communication between client and outside counsel seeking legal advice with no third parties copied. The skill states that it does not guarantee correctness on these ✅ calls. It describes its work as a first pass and says that the attorney is responsible for the log.